Claude Platform on AWS serves List Agent Versions, a beta Managed Agents endpoint, at a host that includes the AWS region. The curl call signs the request with `--aws-sigv4`, passes AWS keys with `--user`, and sends the session token and workspace ID as headers:

```bash
curl https://aws-external-anthropic.$AWS_REGION.api.aws/v1/agents/$AGENT_ID/versions \
    -H 'anthropic-version: 2026-10-21' \
    -H 'anthropic-beta: managed-agents-2026-04-01' \
    --aws-sigv4 "aws:amz:$AWS_REGION:aws-external-anthropic" \
    --user "$AWS_ACCESS_KEY_ID:$AWS_SECRET_ACCESS_KEY" \
    -H "x-amz-security-token: $AWS_SESSION_TOKEN" \
    -H "anthropic-workspace-id: $ANTHROPIC_AWS_WORKSPACE_ID"
```